A team reviewing brand guidelines from Tribe AI's Brand Voice plugin for Claude Cowork can see which unresolved matters are most pressing, because the guideline template ranks them. Anything that blocks completion of the guidelines is High Priority. A question that improves quality is Medium Priority, and one that is merely nice to have is Low Priority. These three tiers make up the part of the template titled "Open Questions for Team Discussion".